**The three authorization states of Zoom Apps guest mode**

Zoom Apps guest mode defines three authorization states that progress in a fixed order: Unauthenticated, then Authenticated, then Authorized. The Zoom plugin in Anthropic's `knowledge-work-plugins` repository describes each one. An Unauthenticated participant has no Zoom identity and gets a limited UI. An Authenticated participant has a Zoom identity and can be sent through `promptAuthorize`, the SDK call that asks for authorization. An Authorized participant has OAuth tokens and full app access, with all APIs available.